A bakery owner opens his inbox to hundreds of messages and worries that an angry wholesale customer is buried somewhere among the newsletters.

Anthropic's Small Business plugin includes a skill called business-pulse whose Watch List is built from Gmail or Microsoft 365 mail through the `search_threads` tool. Claude runs three searches. Urgent threads come from the query `is:important OR is:starred` over the last 7 days. Customer escalations come from terms like "escalation," "complaint," "cancel," "refund" and "urgent," also over the last 7 days. Time-sensitive requests come from `is:unread` combined with keywords like "deadline," "ASAP" and "today." A recent message from that wholesale customer asking for a refund would match the escalation search, and an unread note saying "need this today" would match the time-sensitive one.